**Reference table: where `ant` traffic can go with a self-hosted Claude Managed Agents server**

Two separate settings matter after a developer logs in to a self-hosted Claude Managed Agents server with `cma-server-admin login`. One is the `ant` CLI profile `cma-server`, which the login writes. The other is the environment variable `ANTHROPIC_BASE_URL`, which the developer sets to the URL that the login used. The profile is not enough on its own. If the variable is missing, a request can land at `api.anthropic.com` even when the profile is passed or active, and every key, secret, or other piece of data in the request lands there with it.

| Situation | Behavior | What to do |
| --- | --- | --- |
| `ant beta:worker` command, variable set | Reaches your server | Nothing further |
| `ant beta:worker` command with `--profile`, variable unset | `--profile` is ignored, and the request can go to `api.anthropic.com` | Set the variable first |
| A worker's environment key went to `api.anthropic.com` | The key has left your server's path | Replace the key |
| Another `ant` command that should use your login | Uses the profile when given `--profile cma-server` | Pass the flag and keep the variable set |
| Another `ant` command after `ant auth logout` | No longer uses the active profile | Keep the variable set so that requests do not go to `api.anthropic.com` |
| Claude Code, with `cma-server` as the default profile | Can send your token to the Claude API | Make a different profile the default |

The variable is set like this, in a terminal kept for the server and not used for Claude Code or `docker compose`:

```bash
export ANTHROPIC_BASE_URL=https://cma.example.com
```